The `/ip-legal:cease-desist` skill in the ip-legal plugin of Anthropic's claude-for-legal repository follows `## Decision posture on subjective legal calls`, a heading in the user's practice profile (the plugin's configuration file). It tells Claude not to silently decide that things are fine when uncertain whether there is infringement, whether a mark is confusingly similar, whether a work is substantially similar, whether a claim is colorable, or whether sending is safe. Claude is instead to flag the question for attorney review, surface the factors cutting both ways, and note the uncertainty.